Conversation history on Anthropic's consumer offerings, for example Free Claude.ai or the Claude Pro plan, is the record of a user's earlier prompts and conversations. These stay available in the user's dashboard so that the person can see them. The history is under the user's control: they can delete conversations from it. This description applies to consumer plans, while Claude for Work and the Anthropic API, as commercial products, are documented on their own.